An aquarium-care chatbot needs a second model to answer when the first one declines, and its developer wants the fewest possible round trips. Claude Platform offers two automatic ways to retry a refusal, and they differ in request count.

With server-side fallback, the API does the retrying, so a single request produces the answer. With client-side fallback, a beta feature of the Claude SDKs, the SDK receives the refusal and sends another request, making two in total.

The developer should first check whether server-side fallback is available for the chatbot's model and platform, and pick it if so. Client-side fallback is meant for the other case: the app calls Claude through an SDK, and the API can't retry for that model or platform. There, the extra request is what gets the user an answer.